Two Claude models give no control over mismatched thinking unless thinking is adaptive. After compaction (a Claude API beta), an app on Claude Haiku 5.5 or Claude Sonnet 5.5 with some other thinking setting must protect its kept turns itself. It can meet all three conditions: every compaction runs on a model with preserved thinking, kept turns directly follow the summarized messages unchanged, and `system` and `tools` stay the same. Alternatively, it can strip `thinking` and `redacted_thinking` blocks from the kept turns. The reason is that `block_binding`, and with it `prefix_mismatch_behavior`, functions on these models only under `thinking: {"type": "adaptive"}`.